To keep the console tidy, a helper script for a comic-book cataloging app ends each `ant` call with `2>/dev/null`. Its author now suspects that the calls aren't using his browser login, and he sees nothing on screen to confirm it.

The redirect is throwing away the evidence. When an exported `ANTHROPIC_API_KEY` or `ANTHROPIC_AUTH_TOKEN` overrides a login profile (the saved login from `ant auth login`), Anthropic's `ant` CLI says so in a note on stderr. Running one call without the redirect makes the note visible.

He can also ask directly:

```sh
ant auth status
```

The output shows which credential source won. It reports status only, so its exit code shouldn't be scripted against as a health check. If a variable won, unsetting it lets the profile through; from `ant` 2.17.0, a profile passed with `--profile` is not overridden in the first place.